**Q: The Executive Summary in the portfolio-rebalance-review drift report tells me whether a client's allocation is suitable, correct?**

No. In Anthropic's Claude for Financial Advisors plugin, the drift-analysis template bars any suitability call in the Executive Summary. It asks for three or four sentences on where the household stands against its reference and the one or two differences that matter most. Each difference is described as within or outside that reference, never good or bad, or as "no stated reference on file" where none exists.

The first sentence names the reference exactly as the drift table labels it. If a draft rebalance plan follows, one clause says so and names the sleeves it addresses, without further detail. Nothing may appear that the tables do not support.